A full team and three months of build time went into one tool at Nick Benyo's previous employer. At Jamf, where he is a Software Engineer, he said something comparable was built in under 45 minutes. That build combined branching logic, role-based filtering, Jira integration, progress tracking and structured file export in a conversational UI. It was the engineering team's self-evaluation skill, made in Claude Cowork, and both figures come from Benyo's Q&A with Anthropic.